**With my own client tools I write a description and a schema. How much of that does Claude's built-in code sandbox want from me?**

None of it. The code execution tool on the Claude API takes no parameters beyond its type and name. In the Python SDK:

```python
client = anthropic.Anthropic()

response = client.messages.create(
    model="claude-opus-5-6",
    max_tokens=4096,
    messages=[{"role": "user", "content": "Run code to sum the first 500 primes"}],
    tools=[{"type": "code_execution_20250825", "name": "code_execution"}],
)
```

That one entry automatically gives Claude two sub-tools. `bash_code_execution` runs shell commands in the sandboxed container. `text_editor_code_execution` views, creates, and edits files, and writing code counts as one of those file operations. You don't list either sub-tool yourself; both arrive with the `code_execution` definition.